Marcus maintains a small open-source library and keeps one long conversation with Claude that hands his tasks to parallel sessions. This morning a banner appears across that conversation: "Claude's replies aren't getting through". Four sessions are mid-task, and he worries that any reset will wipe them out.

In Claude Code Projects (public beta), those sessions are called threads, and restarting Claude leaves them unaffected. Marcus can click **Restart Claude** on the banner itself. The same action is available under **Project settings > Advanced**, where he clicks **Restart** in the **Restart Claude** row.

Either route makes Claude reconnect to the project conversation. The one cost is the reply in progress: whatever Claude was partway through writing at the time of the restart is lost.